**Q: My team runs everything on Google Cloud and I'm supposed to call Claude through Vertex AI from a Python notebook. Is the normal Anthropic package enough, or do I need something else?**

Install the Anthropic Python SDK with its `[vertex]` extra. The extra, written in square brackets after the package name, pulls in the specific components needed to connect to Google Cloud's Vertex AI platform. The Claude Academy course "Claude with Google Cloud's Vertex AI" installs it from a Jupyter notebook cell with this magic command:

```bash
%pip install "anthropic[vertex]<1"
```

The `<1` part keeps the package below version 1. The course pins that version because newer ones reject settings that its later lessons teach, such as temperature and prefilled assistant messages.